**I saw an Adobe plugin in the Claude marketplace. Is it just Photoshop inside Claude?**

No, it covers much more than Photoshop. The plugin is Adobe for Claude, listed in the Claude marketplace with the tagline "Design, combine, and edit with Adobe pro tools". It brings creativity and productivity capabilities from nine Adobe products directly into a Claude conversation: Acrobat, Photoshop, Lightroom, Illustrator, Firefly, Premiere, Adobe Express, InDesign, and Stock. Photoshop is one name on that list, alongside Acrobat and Premiere, and the plugin's listed tasks include PDF and video work as well as photo editing.